**Q: I installed the partner-built Zoom plugin from Anthropic's knowledge-work-plugins repository on GitHub. Where does it list Zoom's OAuth scopes, and what does it say `phone:master` is for?**

Look at `skills/oauth/references/classic-scopes.md` inside `partner-built/zoom-plugin`. That reference file goes through Zoom's classic OAuth scopes one by one and lists the APIs associated with each. At the top it credits Zoom's developer documentation, https://developers.zoom.us/docs/integrations/oauth-scopes/, as where the list comes from. Under the Phone heading, `phone:master` is described as "View and manage all sub accounts' Zoom Phone information". The neighbouring scopes have different descriptions: `phone:read` is "View your phone information" and `phone:read:admin` is "View all users' phone information".